**Decision guide: matching a Google Ads problem to a skill in Google Ads Optimizer**

Google Ads Optimizer is a Claude marketplace plugin from Automations.app. Four of its skills, as its listing describes them, address different kinds of trouble, and the symptom indicates which one fits.

**Results have fallen across the whole account.** Choose `google-ads-audit`. It triages an account-wide performance drop and prioritizes fixes across campaigns. The same skill runs a general Google Ads audit.

**The conversion numbers look wrong.** The matching skill is `google-ads-conversion-qa`, which diagnoses conversions that are inaccurate or missing. Its scope also takes in duplicate actions, tracking lag and poor lead quality.

**The question concerns spending or bids.** Turn to `google-ads-budget-bidding`. It reviews budget pacing, impression share and bid strategies, along with target CPA (cost per action) or target ROAS (return on ad spend). Options for reallocation are part of the same review.

**The ad or the page behind it seems weak.** Use `google-ads-creative-landing-pages`. This skill reviews the relevance of Google Ads Search ads, drafts concepts for responsive search ads, and diagnoses post-click friction, meaning friction that a visitor meets after clicking the ad.

In short form, a drop everywhere points to `google-ads-audit`, doubtful tracking to `google-ads-conversion-qa`, pacing and bid targets to `google-ads-budget-bidding`, and ad relevance or landing trouble to `google-ads-creative-landing-pages`.